Month-end close, books review, new client onboarding and weekly accounts payable are the kinds of accounting work named as examples for one plugin in the Claude marketplace. A firm whose deliverables go beyond those four can, by the listing's account, build its own checklists to cover them. The plugin described this way is Meridian Connector for Xero.